**Q: What labels can a piece of a claim get from `/fact-check` in the claude-agent-sdk-demos research agent?**

Each component of the claim receives one of five verdicts during the verification assessment step of this slash command from Anthropic's claude-agent-sdk-demos repository:

- **TRUE** means strong evidence supports it.
- **FALSE** means strong evidence contradicts it.
- **PARTIALLY TRUE** means some aspects are correct and others are not.
- **UNVERIFIABLE** means it cannot be confirmed with available sources.
- **MISLEADING** means it is technically true but lacks context.

Note the difference between FALSE and UNVERIFIABLE. FALSE requires strong contradicting evidence, while UNVERIFIABLE covers the case where the available sources do not allow confirmation. MISLEADING applies to a statement that is technically accurate yet missing context.